The stack template mentions "the Console" and says to contact Anthropic, but the sysadmin at a community theater has no such login. The theater uses a script-analysis assistant sold by a software company, which sent over the file and an organization id.

With Enterprise Frontier Safeguards (EFS) on Claude Platform, a customer whose `OrganizationId` came from another company turns to that company wherever the Amazon S3 template speaks of the Claude Console or Anthropic. The sequence is:

1. Before deploying, give the company the AWS account's ID, the bucket's name and the AWS region.
2. Deploy, adding `UserProfileId=` with the user profile ID that the company has.
3. Tell the company that the deploy is done.

The company registers the bucket, and the company, not the theater, presses "Test setup", the check that reads the bucket's configuration and tries the roles.